**`role_type` in a Zoom Video SDK JWT**

`role_type` is the field of a Zoom Video SDK JWT payload that sets a user's role in a session. A value of 0 means participant and a value of 1 means host. In the Zoom plugin for Claude's example token endpoint for the Zoom Video SDK UI Toolkit, the field is filled from the `role` value in the request body:

```typescript
const { sessionName, role, userName } = await request.json();
// in the payload:
role_type: role, // 0 = participant, 1 = host
```